With the Claude Code Analytics API, an organization can put its daily Claude Code metrics to several business uses. Executives can get dashboards that show the impact on development velocity. Managers can follow individual and team productivity over time. Spending patterns can be monitored and costs allocated by team or project. Adoption monitoring shows which teams and users get the most value, and the same numbers serve as concrete return-on-investment (ROI) evidence for justifying and expanding Claude Code internally. The API belongs to the Admin API and requires Admin API credentials.